`pincode_updated` is the customer SDK event in Zoom Cobrowse that emits the PIN agents should be given:

```js
session.on("pincode_updated", ...)
```

The "Two Roles Pattern" guide in the partner-built Zoom plugin for Claude treats this emitted value as the source of truth for the PIN in practice. It also warns against relying on placeholder or provisional PIN values taken from pre-start backend records for user-facing flows.